**Up-to-date browser, but attachments and drafts still do not work**

A current browser does not rule out every cause when Claude for Outlook fails to search, read an attachment, or change the draft you have open. Certain tools produce the same failures as an outdated browser: content blockers, such as ad blockers. To test for this, disable the blocker, reload the page or restart Outlook, and try the action once more.